**Q: I'm new to the Zoom Video SDK on Windows. The Zoom plugin in anthropics/knowledge-work-plugins has a video-rendering example, so how does it organize all the video tiles?**

It wraps them in a C++ class called `VideoCanvasManager`. The example lives in the repository's partner-built folder. You construct the manager with a parent `HWND` (a Windows window handle) and an `IZoomVideoSDK*`, the pointer to the SDK object. Each video, whether your own or a remote user's, gets a separate child window inside that parent. The destructor calls `UnsubscribeAll()`, so destroying the manager also ends its subscriptions and removes its video windows.

```cpp
VideoCanvasManager::VideoCanvasManager(HWND parentWindow, IZoomVideoSDK* sdk)
    : m_parentWindow(parentWindow)
    , m_sdk(sdk)
    , m_selfVideoWindow(nullptr)
    , m_selfCanvas(nullptr) {
}

VideoCanvasManager::~VideoCanvasManager() {
    UnsubscribeAll();
}
```